**Q: Documents are loaded in LlamaIndex. How do I make them searchable, the way the Claude Cookbook RAG example does?**

Build a vector index from them. In the Python notebook "RAG pipeline with LlamaIndex" (published March 1, 2024), the indexing step is one call to `VectorStoreIndex.from_documents`, with the class imported from `llama_index.core`:

```python
from llama_index.core import SimpleDirectoryReader, VectorStoreIndex

documents = SimpleDirectoryReader("./data/paul_graham").load_data()
index = VectorStoreIndex.from_documents(documents)
```

By this point the notebook has already assigned Claude Opus 5.5 to `Settings.llm`, the Hugging Face model `BAAI/bge-base-en-v1.5` to `Settings.embed_model`, and 512 to `Settings.chunk_size`. The following step turns `index` into a query engine.